An engineering manager at a logistics company is deciding whether to block out team time for online training. He has sat through talks that were all slides, so he wants to know what actually happens in a session before he asks five developers to attend.

In the "Build faster with Claude on Google Cloud" webinar series from Anthropic and Google Cloud, each session covers a specific implementation topic. Three things make up what a session covers: live technical demonstrations, implementation patterns for building production-ready Claude use cases on Google Cloud, and answers to top developer questions from the community. Because every session takes one topic, the manager can match sessions to his team's current work and choose the ones that apply.